**`BetaAnalyticsProjectActivity`**

`BetaAnalyticsProjectActivity` is the type of each row in the `data` array returned by the Claude API's beta Get Chat Project Usage endpoint, `GET /v1/organizations/analytics/apps/chat/projects` (Claude Enterprise plan, `read:analytics` scope). A row identifies the project with `project_id`, a tagged id of the form `claude_proj_...`, and with `project_name`. Activity appears in `message_count`, the number of messages sent in the project on the requested day, along with `distinct_user_count` and `distinct_conversation_count`. The fields `created_at` and `created_by` describe the project's creation.